Two services power a beekeeping advice line, and both fail with a 400 on the day the developer asks the API to choose a backup model for refused questions. The messages differ, but a single header change clears both.

The first service sends no accepted `server-side-fallback` beta and receives `fallbacks: Extra inputs are not permitted`. The second sends the `server-side-fallback-2026-06-01` beta together with `"fallbacks": "default"` and receives `fallbacks: Input should be a valid array`.

Server-side fallback, the beta that retries a refused request on another model, should be enabled with `server-side-fallback-2026-07-01`. The second service has one alternative: replacing `"default"` with a list of entries. If the first message persists with the right header, the platform doesn't take the field. The beta runs on the Claude API and on Claude Models on Google Cloud (Anthropic managed).